**Q: I've read up on what gets blocked on Claude Fable. Can I assume Opus and Sonnet follow the same rules?**

Don't carry the Fable rules over. Anthropic builds its safeguards to match the capabilities of each model, and the ones described for Claude Fable 5.2, Fable 5.1, and Fable 5 were designed for those Mythos-class models, which perform at a very high level in areas including cybersecurity and biology.

Claude Opus and Claude Sonnet safeguards are covered separately, in the Claude Help Center articles "Why Claude switched models in your conversation with Opus models" and "Why Claude switched models in your conversation with Sonnet models." The distinction matters even if you select Fable: Opus has its own safety systems, so a request that falls back from Fable to Opus 5 or Opus 4.8 can be blocked again.